The working folder in a Claude Cowork contract review is the folder on your machine that Claude reads from and writes to. To set it, put the incoming MSA and your contract playbook together in one folder, click **+ Add folder** in the Claude desktop app, and select that folder. Claude reads the two documents from it and writes the clause table and the redlined draft back into it, next to the original.